After a failed setup run, a developer at a newspaper wants a clean slate for the Claude Enterprise MCP tunnel serving the article archive. Her habit is to wipe stored state before any retry.

Here that state should stay. It can contain a certificate authority (CA) that is already on the tunnel, and setup keeps a CA that it finds there. What to preserve depends on the deployment tool:

- **Helm and Argo CD:** keep the `mcp-tunnel` Secret.
- **Docker Compose:** keep the `data/` directory.

With those in place, she reruns setup using the procedure for her tool. If her install uses another name, that name replaces `mcp-tunnel`. On a research preview tunnel, the repair steps require release 3.0.0 or later.